**Whether to delete a home-made enlarge button**

Ravi sells a Gantt-chart app to many companies that use Claude. Now that Claude can open apps next to the chat, he plans to remove the enlarge button he built himself.

He should keep it. Claude's side panel isn't available in every organization or conversation, and an MCP App view (one rendered instance of the app's UI) needs its own full-screen button for those cases. Where the side panel isn't available, requesting `fullscreen` from a click or key press in the view opens it full screen, if Claude offers that mode. In TypeScript with the MCP Apps SDK:

```ts
const context = app.getHostContext();
const canExpand = context?.availableDisplayModes?.includes("fullscreen") ?? false;
expandButton.hidden = !canExpand || context?.displayMode === "fullscreen";

expandButton.addEventListener("click", async () => {
  await app.requestDisplayMode({ mode: "fullscreen" });
});
```